**Q: I want the Claude Code binary on my self-hosted runners pinned, but I'd like plugins to keep getting updates. I assumed plugins updated on their own anyway?**

They don't. On Claude Code self-hosted runners, the runner turns off auto-update inside the sessions it spawns, and plugin marketplaces don't auto-update either. To let plugins auto-update while the binary stays pinned, set this variable in the runner's environment:

```
FORCE_AUTOUPDATE_PLUGINS=1
```

With it set, plugins update automatically and, by default, sessions continue to run the Claude Code version you installed on the host or built into the image. Self-hosted environments are in public beta on Team and Enterprise plans.